**Append or overwrite? Not sure where the `failed` result goes when I stop an async tool call.**

Look at what follows the call's last result in `messages`. If a response from Claude comes after it, add the `failed` result. If none does, replace that last result instead, because on the Claude API a message can contain only one result for each call. When the block you replace is a progress update (a later result with `"status": "running"` that carries partial output), copy its output into the new result, or it's lost.

Check the last response too. Any `tool_use` block there without a result needs its answer in the same message. A held wait call, which is a call by Claude to the `wait` tool that you haven't answered yet, gets the recommended text `A result arrived.`